**Is the Porkbun plugin in the Claude marketplace an official thing, or a third-party wrapper?**

It is official. The Porkbun plugin listed in the Claude marketplace is the official Porkbun MCP server, and its listing describes the job in one line: it "exposes the Porkbun v3 API as native tools for AI agents." In practice, operations of the Porkbun v3 API appear to the assistant as named tools that it can call, such as `check_domain`, `list_domains` and `register_domain`. The marketplace page carries an "Add to Claude" link for the plugin. The API version that the listing names is v3, so that is the version of Porkbun's API behind the tools.